Hours saved on account research each day and improved conversion rates for emails and calls are the two headline results in one of Anthropic's customer case studies. A third benefit listed for sales reps is generating more qualified pipeline. All three are attributed to a Claude-powered AI sales assistant made by Tome, a small North American software company.